# Test fixtures for code that interprets Security posture results

A reporting tool that reads Security posture results from the Compliance API needs fixtures for the combinations that surprise people. Security posture is the claude.ai page that rates Claude settings against Anthropic's recommended controls. In this Python list, the check column is the test's own label for the automatic comparison of a control's current value with its recommended value. The attestation column holds the value in effect.

```python
# (control, check, attestation in effect, expected result)
CASES = [
    ("sso_enabled", "meets", None, "passed"),
    ("sso_enabled", "misses", None, "failed"),
    ("sso_enabled", "misses", "accepted_risk", "passed"),
    ("sso_enabled", "misses", "completed", "failed"),
    ("oauth_conditional_access", None, None, "not_attested"),
    ("oauth_conditional_access", None, "accepted_risk", "passed"),
    ("oauth_conditional_access", None, "control_failed", "failed"),
    ("allowed_invite_domains", None, "control_failed", "descriptive"),
]
```

The first four rows cover an automatic control. Its check decides the result unless an attestation is in effect, as in row three. Row four captures an exception in the API response: an automatic control attested as Completed while its check fails comes back `failed`.

Rows five to seven cover a manual control, whose setting Anthropic cannot read, so a person decides. Without an attestation in effect it is `not_attested`. Rows six and seven both describe a control that is not in place, yet accepting the risk yields `passed` while attesting Failed yields `failed`.

The last row covers an information-only control, which is reported and never rated, even when attested. Controls that do not apply or could not be read are `descriptive` too.

Keep the last two columns in separate types. Attestations use `completed`, `accepted_risk` and `control_failed`, while results use `passed`, `failed`, `not_attested` and `descriptive`.